**Q: I've been using the Anthropic PHP SDK since mid-December 2026 and remember getting read-only repos for Claude Tag Bundles. Could I create bundles from PHP back then too, or did that come later?**

Creating them came later. Version 1.21.0 of the Anthropic PHP SDK, released on 2026-12-14, added read-only repositories to Claude Tag Bundles. Support for creating and renaming Claude Tag Bundles was added in version 1.25.0, released on 2026-12-22. That 1.25.0 release also added support for Claude Tag Bundle credentials and domains.

So 1.21.0 is the version for read-only repositories, while creating a bundle, renaming one, or working with its credentials and domains calls for 1.25.0.